Only two environment variables are marked as always required in the Rivet SDK reference that ships with the Zoom plugin for Claude; the rest are optional or depend on the setup. The pair carries the client ID and client secret, either OAuth or product credentials, that a module uses. Both values appear in the Zoom App Marketplace under your app -> Basic Information, labeled Client ID and Client Secret. In the `.env` file of a Rivet-based integration they are stored as `RIVET_CLIENT_ID` and `RIVET_CLIENT_SECRET`:

```env
RIVET_CLIENT_ID="..."
RIVET_CLIENT_SECRET="..."
```